Financial Summary (3-Year) is the table of a target's results in S&P Global's Corporate Development tear sheet, defined by the tear-sheet skill in anthropics/financial-services. It resembles the version in the IB/M&A (investment banking) tear sheet but adds emphasis on R&D and capital efficiency. Its ten rows are Revenue, Revenue Growth %, Gross Margin %, EBITDA, EBITDA Margin %, R&D Expense, R&D as % of Revenue, Capex, Free Cash Flow and FCF Conversion (FCF/EBITDA), each shown across three fiscal years.